**How do I write an allowlist entry for a local MCP server in Claude Code?**

I'm new to administering Claude Code. One of our MCP servers starts through `npx` and has no URL. How do I point at it in the allow or deny list?

Use a `serverCommand` entry. Claude Code's `allowedMcpServers` and `deniedMcpServers` settings filter which configured MCP servers can load, and `serverCommand` is the key that identifies a stdio server, meaning a local server that a command starts. The command and all of its arguments go into a single array:

```json
{
  "allowedMcpServers": [
    { "serverCommand": ["npx", "-y", "@modelcontextprotocol/server-filesystem", "."] }
  ]
}
```

When it checks a server, Claude Code compares that array against the command and arguments in the server's own configuration. The same entry shape works in `deniedMcpServers`.